**Sending an MCP request without discovery**

Can a Model Context Protocol (MCP) client send its first real request without asking the server about itself? Under the stateless design accepted in SEP-2575, dated 2025-06-18, it can: no preliminary step gates access to the server's RPCs. The client still has the option of asking first, because every server is required to provide the endpoint for that purpose. That endpoint, mandatory for servers and optional for clients, is `server/discover`. Treat SEP-2575 as a record of the accepted design; authoritative rules live in the current specification.